At the end of each online cooking class, Yuki's Windows app thanks attendees in Zoom chat. She would like a couple of words in that message to be clickable, rather than pasting a bare web address.

A link needs more than a range, since the builder must also know the address. On `IChatMsgInfoBuilder`, the Zoom Windows Meeting SDK's chat message builder, several style methods therefore take an attributes argument first: `SetFontColor(FontColorAttrs, start, end)`, `SetBackgroundColor(BackgroundColorAttrs, start, end)`, `SetFontSize(FontSizeAttrs, start, end)`, `SetInsertLink(InsertLinkAttrs, start, end)` for hyperlinks, and `SetParagraph(ParagraphAttrs, start, end)` for paragraph styles H1, H2 and H3.

The chat example in the partner-built Zoom plugin in Anthropic's knowledge-work-plugins repository links the words "this website" (positions 10-21):

```cpp
const wchar_t* content = L"Check out this website for more info";
builder->SetContent(content);
InsertLinkAttrs linkAttrs;
linkAttrs.insertLinkUrl = L"https://zoom.us";
builder->SetInsertLink(linkAttrs, 10, 22);
```